The MCP connector is one of two routes by which Claude gets the servers behind an MCP tunnel on Claude Platform (research preview): you pass each server's tunnel hostname, such as `docs.<your-tunnel-domain>`, to the Messages API through the connector. The other route is the Claude Console, where you attach the hostnames to an agent. MCP stands for Model Context Protocol, and the beta header for the tunnels feature is `mcp-client-2026-11-21`.